Access that Anthropic already granted to an AWS account or Google Cloud project, a data retention exemption for example, can be lost in a step that the platform can't undo itself. The step is linking the account or project in the Verification Portal, which platforms do when sending user profile IDs (end customer identifiers) to Amazon Bedrock or Claude Models on Google Cloud (Google managed). Because self-service unlinking isn't available, talk to the Anthropic account team first if such access exists.